**Generative art usually looks great on black, so I assume the algorithmic-art skill has Claude give the viewer page a dark theme. Correct?**

That's mistaken. Anthropic's algorithmic-art skill lists dark themes among the things Claude should avoid. It tells Claude to keep the Anthropic branding of `templates/viewer.html`, the template for the interactive viewer: Poppins/Lora fonts, light colors and a gradient backdrop.

The sidebar layout also stays in place, in the order Seed, Parameters, optional Colors, then Actions. The skill, published in the anthropics/skills repository, names four things to avoid:

- creating HTML from scratch
- inventing custom styling or color schemes
- using system fonts or dark themes
- changing the sidebar structure